**How to Point Your Domain at a Linktree with Domain for Anything by WeInc**

These steps use the Domain for Anything by WeInc plugin for Claude to send a domain you own, here acme.com, to a Linktree page.

1. **Begin the conversation.** You can type your own request, such as "point acme.com to my Linktree", or use one of the plugin's starter prompts. The five starters are "Connect my domain", "Point my domain to my Notion page", "Use my own domain", "Is this domain free?" and "Is my domain working?".

2. **Sign in to WeInc.** The plugin needs a WeInc account. If you have none, you can create one free when Claude asks you to sign in. Forwarding your domain to any link is also free, so this Linktree setup costs nothing from WeInc. Putting a WeInc website on your own domain is a different case and is part of WeInc's Starter offering.

3. **Let the setup run.** WeInc says that Claude sets this up in seconds. WeInc issues the secure https certificate and gives you one DNS record.

4. **Add the DNS record.** Enter that single record where you bought the domain.

5. **Check the result.** Ask Claude "is my domain working?".

If you are still choosing a name, you can ask "is this domain free?". Nothing is bought in the chat, so that question does not purchase the domain.